**A test suite that documents the example bash tool validator**

Assertions record exactly what a command filter does. The Python function below is Anthropic's example check for commands that Claude requests through the bash tool (`bash_20250124`).

```python
import shlex

ALLOWED_COMMANDS = {"ls", "cat", "echo", "pwd", "grep", "find", "wc", "head", "tail"}
SHELL_OPERATORS = {"&&", "||", "|", ";", "&", ">", "<", ">>"}


def validate_command(command):
    try:
        tokens = shlex.split(command)
    except ValueError:
        return False, "Could not parse command"

    if not tokens:
        return False, "Empty command"

    executable = tokens[0]
    if executable not in ALLOWED_COMMANDS:
        return False, f"Command '{executable}' is not in the allowlist"

    for token in tokens[1:]:
        if token in SHELL_OPERATORS or token.startswith(("$", "`")):
            return False, f"Shell operator '{token}' is not allowed"

    return True, None


assert validate_command("head notes.txt") == (True, None)
assert validate_command("echo 'oops") == (False, "Could not parse command")
assert validate_command("") == (False, "Empty command")
assert validate_command("rm old.log") == (False, "Command 'rm' is not in the allowlist")
assert validate_command("ls ; pwd") == (False, "Shell operator ';' is not allowed")
assert validate_command("echo $HOME") == (False, "Shell operator '$HOME' is not allowed")
assert validate_command("cat data.txt|grep x") == (True, None)  # known gap
```

Every call yields a pair. Acceptance is `(True, None)`, and refusal is `False` plus a reason. The unclosed quote makes `shlex.split` raise `ValueError`, which produces the parse message.

`rm` is refused although no rule names it. That is the advantage of an allowlist over a blocklist, which passes whatever its author failed to anticipate.

The operator cases show the second rule: after the first token, the function refuses the eight listed operators when they are separate words, and anything beginning with `$` or a backtick.

The last assertion pins down a weakness. With no spaces around the pipe, `data.txt|grep` stays one token and the command is accepted. `(True, None)` therefore means only that no obvious mistake was spotted, and it doesn't prove the command safe. The function is a tripwire, so the session still has to run isolated in a container or virtual machine.